On the Claude API's Get Connector endpoint, a 400 results when the organization is given as something other than a UUID or an ID prefixed `org_`. A 404 results when the named organization is not a child of the key's parent organization, or when it has no access to the Connectors API. Both checks apply to the `organization_id` query parameter of `GET /v1/organizations/connectors/{connector_id}`. Access to the Connectors API, which is in beta, is limited to Claude Enterprise and excludes Claude Platform (Claude Console) organizations and those with HIPAA readiness enabled.